**Need a PDF summary from Claude Opus 5.6 using Go. Steps?**

Three steps build the message with the Anthropic Go SDK. First, turn the file's bytes into a string with `base64.StdEncoding.EncodeToString`. Next, wrap that string in a document block using `Base64PDFSourceParam`. Finally, pass the document block and a text block holding your instruction to a single `anthropic.NewUserMessage` call, and send it through the Claude API:

```go
b64 := base64.StdEncoding.EncodeToString(pdfBytes)

msg := anthropic.NewUserMessage(
    anthropic.NewDocumentBlock(anthropic.Base64PDFSourceParam{Data: b64}),
    anthropic.NewTextBlock("Summarize this document"),
)

response, err := client.Messages.New(context.Background(), anthropic.MessageNewParams{
    Model:     "claude-opus-5-6",
    MaxTokens: 16000,
    Messages:  []anthropic.MessageParam{msg},
})
```

The SDK fills in the source's `MediaType` and `Type` for you.